The Clinical Trial Forecast skill, from Anthropic's anthropics/life-sciences repository, hands each step to a separate sub-agent and opens that step's prompt with a note on the local source library. When the run has no outside source, a second note says that the sub-agent has the project files only. In that situation the skill tells the sub-agent to use the files wherever its prompt says to search the web or query a connector, and to write down anything still missing as a gap.